# Troubleshooting: a Claude Code subagent is missing its MCP tools

A subagent in Claude Code is a specialized assistant that runs in its own context window with its own tool access. When one lacks the tools of an MCP server you expected it to have, check these four causes.

**The server name contains `__` and the `tools` entry is incomplete.** For a server called `reports__v2`, the entry `mcp__reports__v2` matches none of its tools. Write `mcp__`, the whole server name, and a trailing `__*`:

```yaml
tools: Read, mcp__reports__v2__*
```

**A `disallowedTools` entry for a similarly named server catches it.** `mcp__reports` and `mcp__reports__*` are meant to withhold a server named `reports`. The tools of `reports__v2` have names that also start with `mcp__reports__`, so either entry removes them too. Name the `reports` tools individually instead:

```yaml
disallowedTools: mcp__reports__run_query
```

**The agent file's folder isn't trusted.** If the server is defined inline in the `mcpServers` field of an agent file under your project's `.claude/agents/`, or under an `--add-dir` directory's `.claude/agents/`, Claude Code skips every inline server in that file until you trust the folder. Look in the debug log: it contains the exact `projects["<path>"].hasTrustDialogAccepted` key for `~/.claude.json`. Trusting a parent folder doesn't count. Versions before v2.1.238 made no such check.

**An MCP restriction blocks the server.** The limits on the main session also cover servers declared in subagent frontmatter: the `--strict-mcp-config` and `--bare` flags, enterprise managed MCP configuration, and the `allowedMcpServers` and `deniedMcpServers` policies. In this case Claude Code skips the server and shows a warning that names what was blocked.